**Briefing: where vendor review output goes and which files it draws on**

The vendor-agreement-review skill in the commercial-legal plugin (repository anthropics/claude-for-legal) sets two kinds of boundary: one around the memo's audience and one around matters.

**Audience.** The skill's destination check runs before any output is produced. If the user has named a destination, such as a channel, a distribution list, a counterparty or "everyone", Claude is to ask whether it lies inside the privilege circle, the set of recipients who can receive the memo without loss of privilege protection. According to the skill, the protection is waived by public channels, company-wide lists, the counterparty or opposing counsel, vendors, and clients (for work product).

When a destination looks outside the circle, Claude is to flag it and offer:

- (a) the privileged version for legal only,
- (b) a sanitized version for the broader channel, or
- (c) both.

The skill warns against silently applying a privileged header and then helping paste the memo somewhere the header won't protect it.

**Matters.** A setting called `## Matter workspaces` in the practice-level CLAUDE.md controls whether work is separated by matter. It is disabled by default for in-house users, and in that state the skill uses practice-level context. If it is enabled but no matter is active, Claude is to ask which matter applies, and the user can run `/commercial-legal:matter-workspace switch <slug>` or say `practice-level`.

With workspaces enabled, three rules follow. Claude loads the active matter's `matter.md` for context and overrides. It writes outputs to `~/.claude/plugins/config/claude-for-legal/commercial-legal/matters/<matter-slug>/`. And it never reads another matter's files unless `Cross-matter context` is `on`.